Customers using Claude models keep their compliance posture through the platform that hosts the models, which are deployed inside authorized environments. Anthropic's reasoning is that an AI model counts as a software component rather than a cloud service. Cloud services, whether infrastructure, platform or software as a service (IaaS, PaaS, SaaS), are what get certified under FedRAMP and DoD Impact Levels.